A developer at a travel-booking service renames a repository on GitHub, then resends Claude's current repository list unchanged, hoping to refresh whatever name is recorded behind the scenes.

That refresh won't happen. In the Claude Tag API (beta, Claude Enterprise organizations only), a Claude Tag Bundle stores each repository's name as of the last change to the list holding it. The stored name affects when the API accepts a former name, which can grant access to a different repository that took it.

An Update Bundle Repositories request that changes nothing leaves stored names as they are. A request that only removes entries also leaves them in two situations: the organization stores data outside the US, or it uses, might use, or couldn't be checked for a customer-managed encryption key (CMEK).